**Scheduled deployments and unpausing**

Scheduled deployments of an agent on a self-hosted Claude Managed Agents server go back to starting sessions once the agent is unpaused. A paused agent refuses new sessions, but that protection lasts only as long as the pause. Before you send the unpause request, review the agent's deployments, and pause or archive each one that you don't want to run.